**Tutorial: a first client tool with the Claude Python SDK**

A client tool is a function that your code runs when Claude asks for it. Its definition has three parts: `name`, `description` and `input_schema`.

```python
client = anthropic.Anthropic()
weather_tool = {
    "name": "get_weather",
    "description": "Get the current weather in a given location",
    "input_schema": {
        "type": "object",
        "properties": {
            "location": {"type": "string", "description": "City and state"},
        },
        "required": ["location"],
    },
}


def execute_tool(name, tool_input):
    return f"Weather in {tool_input.get('location', 'unknown')}: 72°F"


messages = [{"role": "user", "content": "What is the weather in San Francisco?"}]
response = client.messages.create(
    model="claude-opus-5-6", max_tokens=1024, tools=[weather_tool], messages=messages
)
```

Rule out truncation before running anything. A `stop_reason` of `"max_tokens"` means the output hit your limit, and an incomplete tool call can only be recovered by repeating the request with more room:

```python
if response.stop_reason == "max_tokens":
    if response.content[-1].type == "tool_use":
        response = client.messages.create(
            model="claude-opus-5-6", max_tokens=4096, tools=[weather_tool], messages=messages
        )
```

The inner check suits requests without strict tools. With strict tools, remove it and retry with a higher limit after every `max_tokens` stop, because the response can omit the call that was cut off.

Next, run whatever Claude requested:

```python
if response.stop_reason == "tool_use":
    for block in response.content:
        if block.type == "tool_use":
            result = execute_tool(block.name, block.input)
```

The result then goes back to Claude so that it can write its final response.

This manual code shows the mechanics, but most implementations should use the tool runner, which executes tools, formats results and manages the conversation automatically. A request that enables Resumable Messages (beta) needs that feature's steps for both stop reasons, and its tool calls can be in earlier responses of the turn.